`tracer.start_as_current_span("summarize_issues")` opens your own OpenTelemetry span in Python, and an Anthropic SDK call placed in its `with` block is nested under that span. Obtain the tracer first with `trace.get_tracer("my-service")`. The example wraps `client.beta.sessions.events.send`, a method in the SDK's beta namespace, which sends a `user.message` event to an existing session.

```python
from opentelemetry import trace

tracer = trace.get_tracer("my-service")

with tracer.start_as_current_span("summarize_issues"):
    client.beta.sessions.events.send(
        session.id,
        events=[{"type": "user.message", "content": [{"type": "text", "text": "Summarize the open issues"}]}],
    )
```